**Q: I keep going back and forth on what should be a sub-agent and what the main agent should handle itself. Any quick test?**

Anthropic's Agent SDK workshop (anthropics/agent-sdk-workshop) offers one: ask what you would delegate to a specialist employee and what you would do yourself. The line between those two piles is the sub-agent boundary. Work you would hand to a specialist becomes a sub-agent, a focused helper that the main agent delegates to, and work you would keep stays with the main agent.

Roles such as "researcher", "fact-checker" and "translator" show the idea, as each is a focused job of the kind a specialist would hold. An "assistant that does everything" fails the test, because it amounts to a second main agent.